**Planning tools ahead for self-hosted Kubernetes sessions**

No packages can be added mid-session when Claude Managed Agents (beta) sessions run in self-hosted pods created by Anthropic's Helm chart. The container has a read-only root filesystem, and its user isn't root. With the image that Anthropic publishes, an agent works in Alpine Linux and has `bash`, `curl`, `jq`, and the `ant` CLI. Anything else, such as Git, has to be built into an image of your own beforehand. The chart that runs sandboxes this way is `cma-sandboxes`.